A release engineer finds an incompatibility by reading code, the author patches it, and both wonder whether the work is done, since the automated checks stayed green throughout. According to REVIEW.md in anthropics/terraform-provider-anthropic, each breaking-change finding must say whether CI's `breaking-changes` job caught the break. That job, built on `tools/tfcompat`, has Terraform validate, plan and plan to destroy the same configurations and state under the base and the head, and it fails on anything the head treats worse. If the job did not catch the break, the fix is not complete until `tools/tfcompat` catches it too. So the engineer records in her finding that the job missed it, and the patch alone does not close the matter. The exception is a class of break that happens while talking to the API, where she asks for a provider test instead.